**Q: Agent's heading the wrong way halfway through a Managed Agents run. What lets me step in?**

Use the session event stream. In Claude Managed Agents (beta), it lets you send events, stream responses, and interrupt or redirect a session while it runs.

Take an outcome-oriented session, where the agent iterates until its work meets a rubric. Sending a `user.message` event directs the work as it progresses, though this is optional because the agent pursues the outcome on its own. Sending `user.interrupt` pauses work on the current outcome and marks the `result` of the `span.outcome_evaluation_end` event as `interrupted`, which frees you to start a new outcome. In the other direction, `agent.*` events such as messages and tool use show you the progress.